After `scripts/comment.py` in the anthropics/skills docx skill has written the comment files, it prints an XML snippet made of `<w:commentRangeStart>`, `<w:commentRangeEnd>` and `<w:commentReference>`. That snippet has to be added to `word/document.xml`, where it anchors the comment to a specific piece of text. The skill warns that until those markers are placed, the comment exists but is not visible.